A podcast show-notes tool calls Claude on Amazon Bedrock through the `bedrock-mantle` endpoint, and it counts tokens on each transcript before sending it. The developer wants Claude Sonnet 5.6 but can't find it among the models that this endpoint supports.

When the supported models of `bedrock-mantle` don't include Claude Sonnet 5.6, the route is Bedrock's `bedrock-runtime` endpoint, which offers the `InvokeModel` and `Converse` APIs. The model ID for that endpoint is:

```text
global.anthropic.claude-sonnet-5-6
```

One check comes ahead of the switch. The developer confirms support for each feature that the tool relies on before changing endpoints, and token counting is one such feature. Because the show-notes pipeline measures transcripts first, that check decides whether the counting step can carry over to `bedrock-runtime` as written or needs rework.